A startup sells a project-reporting agent, built on Claude Managed Agents, to design agencies. Each agency connects its own workspace accounts. The same startup runs an internal agent whose sessions all use company accounts. The developer needs to decide how to organize these logins.

Vaults, Anthropic's managed credential stores, support both arrangements. You can create one vault per tenant or user, or one shared vault, depending on how your product is organized. He gives each agency its own vault and uses a shared one internally, creating them with the SDK's beta method `client.beta.vaults.create(...)`. Each session names its vault through `vault_ids`.

Inside a vault, the key depends on the credential category. MCP credentials, which authenticate to MCP tool servers, are keyed by the server URL, `mcp_server_url`. Environment-variable credentials are keyed by `secret_name`, the name of the environment variable.